**Q: Does Claude Code's beta tracing put prompts and tool content into spans automatically?**

Not unless you opt in, as of Claude Code 2.1.101. That release improved beta tracing so that it honors three variables:

- `OTEL_LOG_USER_PROMPTS`
- `OTEL_LOG_TOOL_DETAILS`
- `OTEL_LOG_TOOL_CONTENT`

The result is that sensitive span attributes, the values attached to spans in a trace, are no longer emitted unless you have opted in. If you want those attributes in your traces on 2.1.101 or later, these three variables are the ones that beta tracing honors.